**Message thread: earlier messages are fixed**

A message thread on the Claude API does not let a later request alter an earlier message. That limits the edits async tools sometimes call for, such as replacing a call's running result with its final one after an empty response from Claude. The application makes the change in its own copy of the conversation and then replays that conversation in a new thread.